**This will be the first managed policy on our machines: just `disableRemotePreviewScripts` for the Claude desktop app. Anything I should know before creating the file?**

Two things. First, when the computer running the desktop app receives no other Claude Code managed settings, the key shouldn't go in alone. In the managed settings you create, also set `parentSettingsBehavior` to `"merge"`:

```json
{
  "disableRemotePreviewScripts": true,
  "parentSettingsBehavior": "merge"
}
```

Second, Windows has a side effect. Creating a managed settings file there makes users lose WSL sessions until you, as the administrator, allow them. Since this setting governs HTML previews in SSH and WSL sessions, plan to allow WSL as part of the same rollout if your developers rely on it.